**What a beta header unlocks, with Linked billing as the example**

Anthropic releases some Claude API functionality before it joins the standard API. A developer opts in by sending a beta header, which gives access to experimental features and new model capabilities during that early period.

Linked billing is one feature at this stage. It belongs to Claude Platform OAuth and lets a customer's own Claude organization pay for the Claude usage that the customer causes in your product. After the customer links their organization to your OAuth app, you choose on each request whether you or the customer pays. The beta header that the feature requires is `user-profiles-billing-2026-10-01`.

The requirement follows a single request field. `billing_policy` is the field that carries the billing choice, and a request needs the header only if it contains that field. Consider a product that makes two Messages API calls in a row. The first includes `billing_policy` so that a linked customer pays, and it must carry `user-profiles-billing-2026-10-01`. The second is an internal evaluation that omits `billing_policy`, and it can go out without that header even though it comes from the same app.

Model choice doesn't change the feature's status. On the Claude API, Linked billing is offered through the Messages API as a beta on all models, so a request to `claude-opus-5-6` and one to `claude-haiku-4-5-20251001` follow the same header rule.

Beta status also carries a warning. Claude Platform OAuth is prerelease software whose endpoints, parameters and behavior can change during the beta, and it might not be suitable for production use.